To ask Claude about a PNG and include the question in the same turn, a Rust program builds one user message from an array of two blocks. Anthropic's beta Rust SDK base64-encodes the picture itself, so the file's bytes are passed as they are. The question is a `ContentBlockParam::text`, and the picture, converted with `.into()`, is an `ImageBlockParam::from_bytes` call that states its media type.

```rust
MessageParam::user([
    ImageBlockParam::from_bytes(bytes, Base64ImageSourceMediaType::Png).into(),
    ContentBlockParam::text("Describe this logo."),
])
```